# Go/no-go checklist before shipping Verification Portal enrollment

Anthropic programs give approved organizations more access. A product on Claude Platform lets an end customer use one by creating an enrollment link for that customer's user profile, the record that identifies their traffic. The customer opens the link and connects the profile to their own Anthropic organization in the Verification Portal. Work through these gates before release.

- [ ] **Some customer needs a program through us.** If none does, enrollment links can be skipped.
- [ ] **Link creation is enabled for our organization.** If it isn't, links can also be skipped. `POST /v1/user_profiles/{id}/action_urls` answers `404` in that case, exactly as it does for a profile ID it can't find, so confirm the ID before concluding that creation is disabled.
- [ ] **Profiles exist first.** A link can only be created for a user profile that already exists.
- [ ] **Approval is understood as the customer's.** A program works through our platform only when the customer's own organization is approved for it.
- [ ] **Cloud accounts are covered.** Some cloud platforms also require us to link our cloud accounts.
- [ ] **Zero data retention (ZDR) is scoped separately.** Customers apply for ZDR from this link if Anthropic has told us that they do. ZDR comes with its own conditions and its own status field, so it needs its own review.
- [ ] **Our copy matches the ending.** Success appears as **Profile linked**, with **View programs** and **View linked accounts** buttons. The customer stays in the portal afterward, where they can view and apply for the programs available to their organization, so our text shouldn't promise a redirect back to us.